Before a free Friday afternoon, Samir wants everything ready to test the prompt that his language school uses to label student questions by topic. So far he has only a few sample questions that he invented, with no record of the right labels.

He plans to follow the Claude Academy course "Introduction to Evals" and then build his own eval, a test on his own cases that gives him a number to decide from. Building that eval requires three things: a Claude Console account, an API key, and real inputs with expected answers. His invented samples fall short of the third item. He should collect questions that students really sent and write down the correct topic for each one. With those pairs, the account and the key in hand, he can build his eval the way the lessons show.